**Q: Live typing effect in our UI is non-negotiable. Does turning to server-side fallback on the Claude API mean giving it up? And could we show users where the handoff happened?**

You can keep the live text and show the handoff. Server-side fallback, where another model takes over on the server, can be used with streaming on the Claude API. Your application displays text as it arrives. If another model takes over partway through the response, the application can mark that point, for example with a small divider in the message. The example "Streaming a response with server-side fallback" on Claude Platform covers showing streamed text, marking the takeover point, and finding the model that answered.